Copying one tool list into both agents seemed tidy to the developer of a gardening almanac that compiles planting guides. The main agent and its research helper have different jobs, though.

Each agent in a Claude Managed Agents multiagent session (beta) takes its tools from its own config, and the research pattern sets `agent_toolset_20260401` differently for each. The worker puts `"enabled": False` in `default_config`, so only the tools listed in `configs` are on. The lead's `default_config` holds only the permission policy, and its `configs` enable `web_fetch` and `web_search` so that it can verify sources itself.

```python
worker_tools = [{"type": "agent_toolset_20260401",
    "default_config": {"enabled": False, "permission_policy": {"type": "auto"}},
    "configs": [{"name": n, "enabled": True}
                for n in ("read", "glob", "grep", "web_fetch", "web_search")]}]

lead_tools = [{"type": "agent_toolset_20260401",
    "default_config": {"permission_policy": {"type": "auto"}},
    "configs": [{"name": n, "enabled": True} for n in ("web_fetch", "web_search")]}]
```

Pass each as `tools` to `client.beta.agents.create` in the Python SDK.